**Q: I'm on Max and the shortcuts I saved in Claude in Chrome won't run anymore. A friend on a Team plan says hers work. Are mine lost?**

They aren't lost, but they no longer run on Pro and Max plans. You can still view and copy them in the extension's settings. To reuse instructions now, save them as a skill and type "/" in the side panel.

Shortcuts, the older way to reuse prompts, work only in the classic side panel on Team and Enterprise plans, which would explain your friend's case. In that panel, a user saves a prompt as a shortcut, types "/" in the chat, and selects it to apply the same instructions. Editing and deleting happen through the extension settings.